# Design note: what carries over in Claude Code, and across which boundary

Claude Code keeps different kinds of session state across different interruptions. Knowing the boundary for each tells you what is safe to close.

**Task list items outlast context compaction.** The task list is the checklist Claude builds to plan multi-step work. Its tasks persist when the context is compacted, which helps Claude stay organized on larger projects. The display state carries over too: leave the list expanded, and Claude Code expands it again at your next launch into a session that still has tasks, for example through `--resume` or `--continue`.

**A task list can span sessions if you name it.** Setting `CLAUDE_CODE_TASK_LIST_ID` points Claude Code at a named directory in `~/.claude/tasks/`, so sessions can share one list:

```bash
CLAUDE_CODE_TASK_LIST_ID=my-project claude
```

**Side question threads in VS Code outlast window reloads.** In the VS Code extension (v2.1.227 or later), questions asked with `/btw` accumulate in a thread in the side question panel. Reloading the window leaves the thread intact, but it is bounded in two ways. Only the 20 newest exchanges are kept, and stored threads expire according to `cleanupPeriodDays` whenever Claude Code can safely determine the retention period. To discard a thread yourself, click the panel's trash icon.

**A usage-limit wait lives only in the open session.** When a claude.ai usage limit halts Claude in the middle of a task, Claude Code waits and picks the task up by itself once the limit resets, displaying a line such as `Continuing automatically at 3:45pm · esc to cancel`. This automatic continue is the default for interactive sessions signed in with a claude.ai subscription, from Claude Code v2.1.234 on. The session has to stay open: after you exit, resuming it doesn't restart the wait.